**For a quick localhost experiment with the Claude TypeScript SDK in a browser tab, can I reuse the key that our production service runs on?**

Create a separate key for it. When you develop or debug with the Anthropic TypeScript SDK in a browser on your own computer, use a Developer API key that is scoped to a single workspace, and choose a workspace with no production data in it. Give the key a short expiration at the time you create it.

A credential in browser code can be copied by anyone who can open the page and used for whatever it permits, so a narrow, short-lived key limits the exposure. You also need the `dangerouslyAllowBrowser` client option set to `true`. Outside this local work, call the Claude API from your back end.